**Can Claude actually render my Carbone template, or only write it?**

It can render templates under one condition: the Carbone Skill has to be paired with the Carbone MCP (Model Context Protocol) server. With that pairing, Claude can render templates via the Carbone API. The Carbone Skill is the official Carbone templating reference in the Claude plugin marketplace, and its listing describes the skill's own role as letting Claude design templates from scratch or embed correct Carbone tags in generated documents. Rendering is listed as an additional ability that comes when the MCP server is used alongside it.